A game studio writes its character-dialogue tool in C# and uses one shared routine that returns a `List<ContentBlockParam>` for every message, including the system messages that set a character's tone. After upgrading the `Anthropic` package to 13.0.0, that list can no longer be assigned as a system message's content.

In v13 of the Claude API's C# SDK, which sends API version `2026-10-21`, a system message carries a dedicated content class. `SystemMessageParamContent` accepts either a string or a list of `TextBlockParam`. Its beta equivalent, `BetaSystemMessageParamContent`, accepts either a string or a list of `SystemMessageContentBlock`. Neither `List<ContentBlockParam>` nor `List<BetaContentBlockParam>` converts to it any longer.

The studio should give system messages their own path: supply the tone instructions as a plain string, or collect them as `TextBlockParam` items. Calls on the beta types use a string or `SystemMessageContentBlock` items instead.